**Can Cowork see `~/.ssh` if I connect my home folder?**

*I assumed that connecting a folder to Cowork gives Claude everything under it. So if a connected folder contains `~/.ssh`, are my keys readable?*

That assumption is wrong for certain folders. Cowork treats some folders as protected and can neither read nor change them, even when they sit inside a folder you connected. `~/.ssh` is one example. Some folders that other apps start programs from are protected too.

Adding such a folder directly doesn't get around this: a protected folder can't be added to a Cowork session either. If a task needs to read or edit something in one of these locations, Cowork won't be able to do that part.